`stream: true` and `eager_input_streaming: true` are two settings used together to stream a tool-using conversation in the Claude API TypeScript SDK. The first goes on the beta tool runner, `client.beta.messages.toolRunner`, and makes each iteration a stream of events. The second goes on the tool and stops the API from buffering that tool's input parameters. Below, `getWeather` is a tool defined with `eager_input_streaming: true`.

```typescript
const runner = client.beta.messages.toolRunner({
  model: "claude-opus-5-6",
  max_tokens: 64000,
  tools: [getWeather],
  messages: [{ role: "user", content: "What's the weather in Paris?" }],
  stream: true,
});
```